No warranties or conditions of any kind, express or implied, come with software distributed on an "AS IS" basis under the Apache 2.0 License, except where applicable law requires otherwise or something else has been agreed in writing. Those terms cover the partner-built S&P Global plugin, whose README in the anthropics/financial-services repository on GitHub names Apache 2.0 as its license.